# Worked example: joining a Claude Code background session two ways

A developer on Claude Code v2.1.285 or later has a session named `billing-refactor` still running in the background, with agent view turned on.

**From the shell.** She wants the session to do one more thing, so she types:

```bash
claude --resume billing-refactor "check the tests too"
```

Claude Code does not load the transcript. It delivers the prompt as the session's next turn, prints `Sent your prompt to the background session (<id>); opening it…`, and then runs `claude attach` on the session in her terminal. Had she typed `claude -p --resume billing-refactor "check the tests too"` at the terminal, the result would be identical, because `-p` does not keep this run non-interactive.

A prompt starting with `/` or `!` would have been held back. So would any prompt at all if the session were waiting on her answer to a question. Either way the session stays unopened, and she sees `Your prompt was not sent to it` along with the reason.

**From inside another session.** Later she is in a different conversation and types `/resume`, the command for switching sessions without leaving Claude Code. She selects `billing-refactor`, which is still running. Her current conversation moves to the background, the terminal attaches to the running session, and Claude Code prints `Opening "<title>", running in the background (<id>)`. Pressing `←` on an empty prompt takes her to agent view, where the conversation she left is listed too.

That switch needs the current conversation to be movable. If she were already attached to a background session, or had session persistence off, `/resume` would only print how to open or stop the running session.